The GitOps repository of a wind-farm maintenance scheduler records an exact identifier beside each Kubernetes package. For the package that connects Claude to the scheduler's tools, someone pasted in a container image's identifier as a stopgap, and a developer now wants the right value.

That package is the Helm chart for MCP tunnels in Claude Enterprise, and it has its own digest (a `sha256:` identifier), separate from the digests of the images. The chart `tunnel` `3.0.0`, released on December 15, 2026, had this one:

```
sha256:0a37c8cdadc366611c92db24d0c13bb616484d036acf7454b1d275fe9d92aa17
```

Values beginning `sha256:c146ff0f` or `sha256:c2c8d7e0` belonged to that release's images, `tunnel-gateway` `v1.0.0` and `tunnel-client` `v0.4.9`. Once an install has been made with `helm`, `helm list -n mcp-tunnel` shows the chart version. The release should be verified before deployment.